Reaching every file on a self-hosted Claude Managed Agents server, no matter who uploaded it or which session it belongs to, is possible for two kinds of caller. One is an administrator, and the other is a request made with the server API key. This follows from role-based access in the self-hosted Files API, which is a preview feature.